**Letter case matters when tools are matched in web_fetch URL sources**

Upper and lower case letters count as different when a Managed Agents agent's web_fetch URL source lists identify a tool, because the comparison is exact. This holds for four lists in the `anthropic_beta_agent` data source of the public beta Anthropic Terraform provider: `except.tools` (tools whose results do not contribute URLs) and `only.tools` (tools whose results do), each under `client_tool_results` and `server_tool_results`. Every entry carries one read-only String for the tool's name, called `name`.

```
tools.agent_toolset_20260401.configs.web_fetch.url_sources.server_tool_results.only.tools
- name (String)
```